Priya runs IT for a logistics firm. Over a year she has pushed hooks, plugins and proxy variables to every developer laptop, and she fears she must rebuild all of it now that developers will sign in to her organization.

She doesn't need to. While a developer is signed in to an organization managed in the Enterprise Admin Console, many of the computer's Claude Code managed settings persist: cloud credentials, proxy variables in `env`, model names, hooks, required versions, managed MCP servers, plugins, the default permission mode, `agent`, and `skillOverrides`.

One item deserves a check. The default permission mode that persists can be `bypassPermissions`, unless Priya turns on **Disable bypass permissions mode** on the **Capabilities** page under **Organization settings > Desktop 3P**. In Claude Code versions before 2.1.337, the default permission mode, `agent`, and `skillOverrides` stop applying at sign-in.